The reviewer of a pull request for a crossword-clue generator asks for evidence that the move from 0.x to 1.x of the `anthropic` Python SDK is complete. So far the author has only written "ran it once, looked fine."

Verification of this upgrade combines four checks over the scope, meaning the files or directories that were upgraded:

1. Repeat the code searches for old 0.x patterns, and give a reason for each remaining hit.
2. Compile everything; this command must pass:

   ```
   python -m compileall -q <scope>
   ```
3. Run the type checker if the project has one configured, since nearly every missed call site is a type error on 1.x.
4. Run the test suite if it is runnable without credentials.

Any check that could not be run, such as tests needing credentials, is listed in the pull request as unverified.